# A Fixed Version as the Basis for macOS Meeting SDK Compatibility

The partner-built Zoom plugin for Claude, kept in Anthropic's `knowledge-work-plugins` GitHub repository, helps with planning, building and debugging Zoom integrations. Among its files is a short reference titled "macOS Versioning and Compatibility", which covers Zoom's Meeting SDK (software development kit) for macOS. Three of its points concern knowing exactly which SDK package an app depends on.

The reference begins by stating its own baseline. Under "Observed Versions" it recorded the local SDK package as `v6.7.6.75900`, and it gave as its documentation baseline the macOS Meeting SDK docs tree that was current when the docs were crawled. The number describes what was observed locally at that time.

Developers are asked for similar precision in their own projects. The recommendation is to pin the exact SDK package, meaning that the project is fixed to one specific package and does not float between versions. A move to a different package is then an upgrade, and the reference attaches a testing duty to it: re-test the controller/delegate contracts, the agreements between the SDK's controllers and delegates that an app relies on.

The third point concerns the record of what changed between packages. According to the reference, the changelog shipped in the SDK package is based on external links. For that reason it advises keeping local upgrade notes that capture exact behavior changes. Together, the pin identifies which package is in use, the re-test checks the contracts when that package is replaced, and the local notes preserve what turned out to be different.